**I wanted one organization webhook endpoint for encryption key events and another for storage events, both pointing at the same handler URL. The second create returned 409. Isn't that allowed?**

Not while both are enabled. Organization webhooks (beta on the Claude API) require each enabled endpoint to have its own URL, and any request that would leave two enabled organization endpoints on the same URL returns a `409`.

You have two ways around it. Give the second endpoint a different URL, or keep a single endpoint and list both groups of event types in its `enabled_events`. For the second option, send `POST /v1/organizations/webhooks/{webhook_endpoint_id}` with the complete list, including the types it already had, because an update replaces the whole list.